**Spotting the platform that slows a briefing**

When a briefing that draws on several tools, such as Slack, Notion and a web dashboard, runs longer than you expected, you can find out which platform is holding it up. A live view lists the connectors Claude is querying at that moment. In the Cowork workspace in Claude, this view is the progress panel.